`$.telemetry` behaves in one of two ways when Claude Code's built-in `telemetry` mod is absent. A plugin calling it may find that no such noun exists on `$`. On an engine that has a `$.telemetry` noun of its own, the plugin finds the noun, but its calls queue nothing. Both cases carry the same meaning: "no analytics here".